**Q: A mutual NDA only covers confidentiality, doesn't it? I don't see why the commercial-legal nda-review skill would need to look for anything else.**

Not necessarily. The nda-review skill in Anthropic's claude-for-legal repository includes a scope check, a test of whether a document does more than its name suggests. According to the skill, mutual commercial non-disclosure agreements (NDAs) can hide:

- standstills
- licensing grants
- exclusivity
- non-solicits
- non-competes
- IP assignments
- a right of first refusal
- most-favored-nation clauses
- arbitration or jurisdiction clauses that govern far more than confidentiality disputes

Claude is told to run this check before it reviews the NDA-specific provisions.